Whenever Lena's researchers give Claude Code a hard problem, the turn dies after a long pause. Her proxy logs one or two roughly 12.5-minute requests, then a run of `504` errors.

On a Claude apps gateway upstream other than `provider: anthropic` (which has a separate procedure), the fix is raising `CLAUDE_STREAM_IDLE_TIMEOUT_MS` in a gateway policy. Lena adds it to each policy in `gateway.yaml` that already delivers Claude Code settings to those developers, under that policy's existing `code`, `cli`, or `settings` key:

```yaml
managed:
  policies:
    - match: {}
      cli:
        env:
          CLAUDE_STREAM_IDLE_TIMEOUT_MS: "1800000"
```

The value `1800000` is the starting point when the longest thinking pause is unknown. By default, the first policy that delivers settings turns off most MDM and `managed-settings.json` settings. She restarts the gateway, then developers restart Claude Code.